# Design note: keeping or dropping telemetry to run Code Mode

**Context.** Code Mode is an experimental, off-by-default Claude Code feature in which Claude writes JavaScript to make tool calls. Three of its startup reasons relate to telemetry settings. Each appears after `Code Mode (experimental) isn't available` near the top of the session.

**Option A: update.** Code Mode has a telemetry settings requirement, and updating Claude Code to meet it addresses all three reasons. This option keeps traces on when the reason is `OpenTelemetry tracing is on`. For `OpenTelemetry is on`, updating and meeting that requirement keeps events and metrics on.

**Option B: stay on the installed version.** You unset variables, and the list depends on the reason:

| Reason | Unset | Condition |
| :- | :- | :- |
| `it needs settings that Claude Code downloads from Anthropic` | The variable that turns off feature-flag fetching, such as `DISABLE_TELEMETRY` | None stated |
| `OpenTelemetry tracing is on` | `CLAUDE_CODE_ENHANCED_TELEMETRY_BETA`, `ENABLE_ENHANCED_TELEMETRY_BETA`, `ENABLE_BETA_TRACING_DETAILED` | You can work without traces |
| `OpenTelemetry is on` | `CLAUDE_CODE_ENABLE_TELEMETRY`, `ENABLE_BETA_TRACING_DETAILED` | You can work without OpenTelemetry export |

`ENABLE_BETA_TRACING_DETAILED` belongs to both OpenTelemetry lists, while the other variables belong to only one. The first row is different in kind: nothing is being exported too eagerly there, and the obstacle is a variable that stops Claude Code from fetching feature flags.

**Recommendation.** A team that depends on its traces, events or metrics should choose Option A, because Option B gives them up for the two OpenTelemetry reasons. After either option, open a new session.